**Finding out who approved or denied a spend limit increase request**

For the question of who approved or denied a spend limit increase request, the Claude API's beta organization resource gives an answer in one of two shapes, `BetaSpendLimitUserActor` or `BetaSpendLimitScopedAPIKeyActor`. The deciding party has its own type, distinct from the type for the party that submitted the request. That type is `BetaSpendLimitIncreaseRequestResolvedBy`, defined as follows:

```
BetaSpendLimitIncreaseRequestResolvedBy = BetaSpendLimitUserActor or BetaSpendLimitScopedAPIKeyActor
```